# Comparing the later parts of a metrics review

The metrics-review skill in Anthropic's Product Management plugin has Claude produce a review in seven parts: a Summary of 2-3 sentences on overall product health, the most notable changes and a key callout; a Metric Scorecard; Trend Analysis; Bright Spots; Areas of Concern; Recommended Actions; and Context and Caveats. The last four answer different questions.

**Bright Spots and Areas of Concern** face in opposite directions.

| | Bright Spots | Areas of Concern |
|---|---|---|
| Question | What is going well? | What needs attention? |
| Targets | Metrics beating targets | Metrics missing targets |
| Direction | Positive trends to sustain | Negative trends, and early warning signals before they become problems |
| Further item | Segments or features showing strong performance | Metrics where the team lacks visibility or understanding |

A metric can therefore be listed as a concern because it is poorly understood.

**Recommended Actions** turns the analysis into specific next steps of four kinds: investigations to run on a concerning trend, experiments to launch that test hypotheses about improving a metric, investments to make in what is already working, and alerts to set so that a metric is watched more closely.

**Context and Caveats** differs from the other three because it qualifies the data itself. It records known data quality issues, events that affect comparability between periods (outages, holidays, launches), and metrics that the team should be tracking but is not tracking yet.